**Hi! Our finance lead asked me to pull the effective spend limits for our organization. I tried guessing `client.organization.spendLimits.list()` in the Anthropic TypeScript SDK. Is that the one?**

Close, but the `list` method you want belongs to the `effective` sub-resource of `spendLimits`. Call `client.organization.spendLimits.effective.list` and give it a params object.

```ts
const effective = await client.organization.spendLimits.effective.list({ ...params });
```

This sends GET /v1/organizations/spend_limits/effective. The return type may surprise you, since its name mentions neither "effective" nor "limits": the call returns a `SpendSummariesPageCursor`. Use that name if you annotate the result in your TypeScript code.